Short stories arrive at a literary magazine from writers the editors have never met. The magazine's agent reads each manuscript, runs a shell command to count words, and updates the submissions tracker. To keep the queue moving, the developer let every tool run freely.

Those manuscripts are untrusted input, and Claude Managed Agents (beta) has a specific recommendation for agents that read it. Each tool has a `permission_policy`, the setting for approving risky actions. When an agent reads untrusted input, no tool that writes files, runs commands, or changes records should have that policy set to `always_allow`.

Both the word-count command and the tracker update fall under the rule, so both need a different policy. The broader decision to review is which tools and which credentials the agent holds while it reads a stranger's manuscript.